# Troubleshooting guide: failures and interruptions in the clinical-trial-protocol skill

The clinical-trial-protocol skill (anthropics/healthcare on GitHub) runs as an orchestrator that executes a series of subskills, one instruction file per step. It saves its state in waypoints, the files kept in the `waypoints/` directory. Each situation below has a defined response.

**If a step fails or returns an error.** The skill instructs Claude to show the error message from the subskill and ask:

```
Retry step? (Yes/No)
```

Answering Yes re-runs the step. Answering No saves the current state and exits the orchestrator.

**If the MCP server is unavailable.** This condition is detected in Step 1, the research step. Claude is told to explain how to install the server and to let the user retry after installing it. No fallback exists, because the MCP server is required for protocol research.

**If the user stops partway.** All progress is already saved in waypoint files, so the skill promises no data loss. Restarting the skill at any time causes the workflow to detect which steps are complete and pick up at the next one.

**If it is unclear how far the run got.** After each step, Claude is to update `waypoints/intervention_metadata.json` and show a progress indicator. Examples given by the skill are "Progress: 3/6 steps complete" and "Progress: 2/2 research steps complete".

Saving to waypoints happens automatically, so choosing to exit after a failed step keeps the work done up to that point.